**Q: I'm new to this. I have a personal Claude account and I'm already in my company's Claude Enterprise setup. If I pick "Bring what you can" for the domain claim, where does my stuff end up?**

The data that can move is added to your organization's Claude Enterprise workspace. Not everything makes the trip: custom skills, Claude Docs, Cowork tasks in the cloud, and connected apps are left in the personal account. Before you confirm, Claude shows a list of what will and won't move, so save the items that stay behind first. After the move, the personal account closes and will be deleted along with anything that didn't move. The move is permanent, and your organization can access what moved.